**Where can I see which repos our company's Claude plugins are coming from?**

Open **Organization settings** in your Claude Team or Enterprise organization and go to **Marketplaces**. Depending on your layout, it's either a tab on the **Plugins & skills** page or a page of its own. A marketplace is a source of plugins, such as a synced GitHub or GitLab repository or one of Anthropic's catalogs. The list shows every marketplace your organization's plugins come from, along with its sync status and how many items it holds.

Select any marketplace to open its own page. The controls there decide when that marketplace syncs and which availability its plugins start with, meaning whether members can see and install them. Owners manage these settings, as do Enterprise members whose custom role covers the organization's libraries.